`CLAUDE.md` is a plain markdown file that Claude Code reads automatically at the start of every session in the directory where the file lives. You don't have to mention it in a prompt or attach it by hand: if the file exists, Claude has already read it. Its role resembles the briefing a capable new teammate gets on the first morning, covering how the team does things, what to avoid, and where the important pieces of the project live.